Picking a variant in an Anthropic Go SDK request means filling a single field and leaving its siblings at zero. A custom tool and the bash tool therefore go into two separate values, since no more than one field may be non-zero and that field alone is serialized for the Claude API:

```go
tools := []anthropic.ToolUnionParam{
	{OfTool: &toolParam}, // toolParam is an anthropic.ToolParam
	{OfBashTool20250124: &anthropic.ToolBash20250124Param{
		Type: "bash_20250124",
		Name: "bash",
	}},
}
```

A struct of this design, with an `Of`-prefixed field per variant, is how the SDK represents a request union.